Dmitri's platform team already runs every company service on its own cluster. A product group now wants to offer a Python Claude Agent SDK agent to many customer accounts, and no account may open another's conversations.

Kubernetes, tier 3 in the Claude Cookbook's "Hosting your agent" notebook, is built for this. It gives pod-per-session isolation, so each conversation runs in its own pod. An authenticating gateway scopes sessions to the tenant that created them. Egress lockdown lets the agent reach `api.anthropic.com` and nothing else, and a warm standby pool spares new sessions the cold start.

The cost is that Dmitri's team operates the cluster, the gateway and Redis. The tier fits multi-tenant production, regulated environments, and teams already on Kubernetes that want agents to follow their usual operational model. It runs locally on a kind cluster:

```bash
cd hosting/kubernetes
ANTHROPIC_API_KEY=sk-ant-... ./kind-quickstart.sh
```